**With HIPAA enabled, how far back can we retrieve Cowork sessions that ran on employees' laptops?**

Thirty days at most. In a Claude organization (with Chat and Cowork as separate options) that has both enabled HIPAA and turned on the Compliance API, Anthropic captures the Cowork sessions that run on members' computers so that the organization can fetch them through the Compliance API. The API returns sessions from the most recent 30 days. When your organization's retention period is shorter than 30 days, that shorter period sets the window instead. On a HIPAA-ready Enterprise plan, the article "Unified Claude Coverage for HIPAA customers" describes what your Business Associate Agreement (BAA) covers.